**Checking Zoom recording permission too early**

Checking recording permission before the app is in the meeting is a common mistake in Zoom Meeting SDK local recording on Windows, according to the Zoom plugin's guide in Anthropic's knowledge-work-plugins repository. The order matters: being in the meeting comes first, and the permission check follows. In the guide's example, the recording setup and permission flow run from a function called `onInMeeting`. The meeting status that must be reached before the check is `MEETING_STATUS_INMEETING`.